# Exercise: when is input cheaper on Claude Fable 5.2 than on Claude Opus 5?

**Given.** Prices are in USD per million tokens at standard speed.

| | Claude Opus 5 | Claude Fable 5.2 |
|---|---|---|
| Input | $5 | $8 |
| Output | $25 | $40 |
| Prompt cache read | $0.50 | $0.20 |

A cache read is input served from the prompt cache. Prompt caching has a 512-token minimum on both models.

**Question.** Counting only uncached input and cache reads, at what mix does Claude Fable 5.2 cost less?

**Solution.** Let *u* be millions of uncached tokens and *c* be millions of cache-read tokens. Claude Opus 5 costs 5*u* + 0.50*c*, and Claude Fable 5.2 costs 8*u* + 0.20*c*. Claude Fable 5.2 adds $3 per uncached million and saves $0.30 per cached million, so the two are equal when *c* = 10*u*.

**Check.** With *u* = 1 and *c* = 20, Claude Opus 5 costs $15 and Claude Fable 5.2 costs $12. One million output tokens reverses the order: $40 against $52.

**Can the same prompts be compared?** Their size limits match. Both models offer a 1M token context window and 128k max output tokens, and they follow the same Messages API and tool use patterns. Mid-conversation system messages carry over to Claude Fable 5.2, as do Claude Opus 5's restrictions on prefill and sampling parameters.

**Scope.** The calculation leaves out cache writes and assumes equal token counts. Fast mode (`speed: "fast"`) has its own input and output rates: $16 and $80 on Claude Fable 5.2, compared with $10 and $50 on Claude Opus 5.